**An Enterprise member with custom roles can't share a plugin**

Turning on the sharing switches under Policy in Organization settings isn't sufficient for Claude Enterprise members who have custom roles, because their roles must also carry the matching capabilities. For sharing with specific people, the required capability is Share skills and plugins with org members. For sharing with user groups, the member needs that one plus Share skills and plugins with groups. Both are set by opening a role in Organization settings > Roles and selecting its Capabilities tab.